**Can I auto-merge accounts when the emails are identical?**

*An existing customer adds our connector and picks Continue with Claude. The address from Claude equals the one in our database, so surely we can link right away?*

Not always. With signing in with Claude (beta), a matching address can require a login to that existing account first. In that case, your authorization server keeps the request that Claude sent and asks the person for a new login.

What follows depends on the account they enter. If it's the matching account, link it and continue at your permission screen, the page where they allow Claude access. If they log in to some other account, don't link it.